**Worked example: reading context size from Claude API usage numbers**

The Claude Cookbook's cost optimization notebook (August 9, 2026) ran an Opus agent through three insurance claims in one conversation, with prompt caching on and no context management. It used a manual loop in the Anthropic Python SDK. Each response `r` was appended as `{"role": "assistant", "content": r.content}`, and the blocks whose `type` was `"tool_use"` were collected. With none present the loop stopped. Otherwise, for each call `tu`, a `{"type": "tool_result", "tool_use_id": tu.id, "content": ...}` block went into a single user message.

Tokens in context for a turn are the sum of three usage fields: `input_tokens + cache_read_input_tokens + cache_creation_input_tokens`.

| Turn | Cache write | Cache read | Tokens in context |
|---|---|---|---|
| 1 | 13,237 | 0 | 13,239 |
| 2 | 135,244 | 13,237 | 148,483 |
| 3 | 547 | 148,481 | 149,030 |
| 11 | 1,029 | 153,479 | 154,510 |

Turn 1 read nothing from cache because the run started cold. The notebook had prepended a nonce (the variant's tag plus `time.time_ns()`) to the system prompt so that cost variants could be compared fairly.

On turn 2 a 5,000-row claims ledger arrived as a tool result. Adding 135,244 and 13,237 gives 148,481, which leaves 2 tokens for `input_tokens` out of the 148,483 total. Reading `input_tokens` alone would have hidden nearly the whole context.

The total never fell again. It drifted from about 149K to 154.5K tokens by turn 11, and the three claims cost $1.7945.